Whether calling a subagent as a tool holds up is judged against the most recent variant that was kept. Under step 4 of the skill in Anthropic's single-agent-loop-kit, the modified system goes through the eval as a new variant, and its directory receives a `change.md` file that opens with a line naming the change. The two variants are passed, kept one first, to `compare.py`:

```bash
python3 <skill folder>/scripts/compare.py .claude/hillclimb/<flow> <last kept variant> <this variant>
```